The vault record is what Claude Managed Agents (beta) sends back when a vault, one end user's collection of credentials, is created. It is returned in full, with seven fields: `type` (set to `"vault"`), `id`, `display_name`, `metadata`, `created_at`, `updated_at` and `archived_at`. On a newly created vault, `archived_at` is `null`.

```json
{
  "type": "vault",
  "id": "vlt_01ABC...",
  "display_name": "Alice",
  "metadata": { "external_user_id": "usr_abc123" },
  "created_at": "2026-03-18T10:00:00Z",
  "updated_at": "2026-03-18T10:00:00Z",
  "archived_at": null
}
```